# The files a Claude eval run produces

An eval for a Claude-powered application has a set of inputs, a runner that sends each input through the app, and a grader. In the layout used by the `/claude-api build-eval` workflow, the runner leaves three kinds of output for each run. A "rep" is one repetition of a case.

**Scores.** `results.jsonl` holds one JSON object per case. An object carries `prompt_id`, the complete text in `prompt`, an ordered list of `tags`, `stop_reason`, `status`, `grade` and `model`. It also carries whichever side-channel metrics were chosen for the eval, such as latency.

**Transcripts.** Each case's full conversation is stored at `traces/<id>_rep<k>.json`. The file is a JSON list of turns shaped `{role, content, thinking?, name?, attachments?}`, where a question mark indicates an optional field. Five roles are allowed: `system`, `user`, `assistant`, `tool_call` and `tool_result`.

**Failures.** Some attempts end before there is anything to score, and those go to a sidecar file named `errors.jsonl`. Typical causes are an API error that persists after retries, an exception in a tool, a hit on the wall-clock ceiling (the hard limit on total time for a case), a crashed grader, and a served model that differs from the requested one. Every failed attempt gets its own line, which states the failure class and the retry count. When the call itself completed, the line also includes `model` and `usage`.

The eval report draws on the sidecar as well as the scores. For each variant, meaning the baseline or a later revision of the app, it prints the error count beside the case count, so a reader sees how many attempts failed outside the scored set.